Channel approval with the Claude Tag API (beta, for Claude Enterprise organizations only) consists of two steps that turn Claude on in one Slack channel. First, set up the channel with the `enabled` setting set to `true`; C# and Go spell the field `Enabled`. Second, right after the setup, attach each Bundle that the channel needs. A Bundle is a named set of access, and attaching it without delay means that Claude's first session in the channel has its tools.